**Reading the response after creating a Skill**

After a successful `POST /v1/skills` call to the Claude API, the response tells the caller when the Skill was created (`created_at`) and last updated (`updated_at`), each as an ISO 8601 date-time. It also gives the Skill's identifier (`id`), its readable label (`display_name`), the ID of its newest version (`latest_version_id`) and its origin (`source`). A `type` field, fixed at `"skill"`, marks the kind of object. Together these fields form the Skill object.